**Q: Required fields for an `mcp_servers` entry?**

Three, all strings. In the Claude Messages API's beta MCP connector, each entry describes one remote Model Context Protocol (MCP) server:

- `type`: currently only `url` is supported.
- `url`: the server's address, which must start with `https://`.
- `name`: a unique identifier for the server.

```json
{
  "type": "url",
  "url": "https://example-server.modelcontextprotocol.io/sse",
  "name": "example-mcp"
}
```

A plain `http://` address does not meet the `url` rule. The fourth field, `authorization_token`, is optional and carries an OAuth token for servers that require one. The `name` must also be referenced by exactly one MCP toolset in the request's `tools` array.